**When a claim chart is the wrong tool**

Claim charts, element-by-element mapping and doctrine-of-equivalents analysis suit utility patents, but they do not fit a patent whose one claim is defined by its drawings. Breaking a figure into a list of elements misapplies the doctrine. That kind of patent is the design patent of 35 U.S.C. §171, recognizable by the `D` that begins its number. Anthropic's `/ip-legal:infringement-triage` skill, in the claude-for-legal repository, bars Claude from using all three utility-style methods once it sees that prefix.